**Q: I'm using the Zoom plugin from Anthropic's knowledge-work-plugins repo, and my project touches several Zoom products. Is there one place that lists the env var names?**

Yes. The Zoom plugin, in the `partner-built` folder of the anthropics/knowledge-work-plugins GitHub repository, has a reference file in its general skill titled "Cross-Product Environment Variables (Hub)":

```
partner-built/zoom-plugin/skills/general/references/environment-variables.md
```

The hub is a normalization map. It lists common `.env` keys across Zoom products, the products that typically use each key, and where to find each value. Product-specific details are kept elsewhere: each product skill maintains its own `references/environment-variables.md` file. The hub links to those files for skills such as `oauth`, `rest-api`, `meeting-sdk`, `video-sdk`, `webhooks`, `phone` and `probe-sdk`.